In code review at an analytics copilot company, someone spots that the gateway relays whatever headers a client's server sends and adds the client's identifier only when that header is missing. A client that supplied its own value would have it passed straight on to Claude.

The company serves Claude with Enterprise Frontier Safeguards (EFS), a beta feature called Preview on Google Cloud, on Claude Models on Google Cloud (Google managed). Each end customer has their own user profile, and the platform sends its ID on every request so that an issue with one end customer can be isolated from the others. A platform that forwards end customers' headers must overwrite `anthropic-user-profile-id`. In the Python gateway, the assignment becomes unconditional:

```python
headers["anthropic-user-profile-id"] = profile_id
```

Here `profile_id` is the `uprof_` ID that the company stored when it created that client's profile.